**I have no feel for whether ten rounds of eval tuning on my Claude app is a coffee break or a whole weekend. What should I work out first?**

Size a single pass over the full eval set. It comes down to N × R on the model you have chosen, where N is the number of eval cases and R is the number of repetitions per case, plus the approximate minutes that one such pass takes. With 50 cases and 4 repetitions, for example, a pass is 200 case runs.

The `/claude-api hillclimb` workflow states this estimate right before asking how many rounds to run until it checks back with you. Eval runs can take anywhere from minutes to hours, so have the figure in hand before choosing between "until plateau", "one round at a time" and "N rounds".